**I installed binder-gauntlet from the anthropics/life-sciences repository. Is there particular wording that's supposed to bring it into play, or do I have to describe the whole workflow each time?**

The skill's description lists the kinds of requests it is for, and they are short. It says to use the skill when a user says "validate these binder designs", "run the gauntlet on these", "check developability" or "sequence liabilities". It also covers less formulaic requests: asking which designs should go to the lab, or asking for controls, a specificity panel or a validation dossier for designed binders. A question such as which of your designed binders deserve to go to the lab therefore falls within what binder-gauntlet describes as its use.